**Aiera plugin: watchlist tools**

The Aiera plugin in the Claude marketplace, which gives access to Aiera's financial data APIs, has two watchlist tools:

```
get_available_watchlists
get_watchlist_constituents
```

One is named for the available watchlists and the other for a watchlist's constituents. Their names follow the same pattern as the plugin's index tools, `get_available_indexes` and `get_index_constituents`. Neither watchlist tool uses the `find_` prefix seen elsewhere in the plugin.